An application that disables thinking partway through a Claude API conversation may still pay input charges for reasoning generated before the change. The cause is retention of thinking blocks from earlier turns, which can continue with thinking off. Retention involves a tradeoff. A larger share of the context window is consumed, and in return the prompt cache can keep hitting from turn to turn. Model performance sees no negative effect from keeping thinking blocks.